An ad that calls a product "#1" or "best" makes a claim whose substantiation can't be verified at review time. For that reason the creative goes to a human for manual review instead of being rejected. Other cases lead to different outcomes: showing or naming a competitor brand triggers legal review, while gambling claims of guaranteed winnings are prohibited outright. This split between rejecting and flagging comes from the sample "Ad Creative Acceptance Policy" for Northwind Media Network in the content moderation example of Anthropic's claude-cookbooks repository.